An on-call engineer for a car repair diagnosis chatbot gets an alert at night. A Claude API call failed with status 400, and the engineer suspects that the customer typed something malformed. The message has this form:

```text
messages.{i}.content.{j}: Input tag 'fallback' found using 'type' does not match any of the expected tags: {tags}
```

The prefix shows where to look. `messages.{i}.content.{j}` is the location of the rejected item in the history, and the item there is a `fallback` block rather than customer text. Such blocks come from server-side fallback, the beta feature that retries a refused request on a different model.

The API rejects the block because this request lacks the `server-side-fallback` beta. Sending it, for instance as `server-side-fallback-2026-07-01`, repairs the failing call. The engineer also checks that all other requests of the conversation send it.